**Q: How do I stop the proxy in a Claude Enterprise MCP tunnel from reaching internal hosts other than my MCP servers? SSRF is my worry.**

Restrict its destinations in the Helm `values.yaml`. Next to `routes`, add an `upstream` key, which makes the full path `gateway.config.upstream`, and put an `allowed_ips` list under it.

To guard against server-side request forgery, fill the list with the tightest IPv4 ranges that still include each server you route to. For example, with a route to `http://10.0.12.7:9000`, one of the ranges has to cover 10.0.12.7.

Your list is a replacement for the proxy's default private ranges and is not added on top of them. Check it against all of your routes so that no routed server is left uncovered.